A staff engineer is rolling out Claude Code to a mobile team. Her first instinct is to walk everyone through repository-wide configuration on day one, although half the team has never run a single task with it.

Anthropic's curriculum for Claude Code orders the material by durability, meaning how long a feature affects your work with Claude, in three levels:

- **Basic:** prompt clarity, file references and model selection, taught as one clear goal, one agentic run, then review.
- **Middle:** Skills, slash commands and MCPs, taught as shaping a repeatable capability.
- **Lasting:** CLAUDE.md, hooks and subagents, taught as shaping every session in the repo.

Her configuration walkthrough belongs at the Lasting level. Day one is better spent on the Basic exercise, which practices clarifying the goal, the behavior Anthropic recommends teaching first for Claude Code.